Users of an internal coding assistant sometimes type a follow-up while the agent is still searching the repository. The developer who maintains it wants the interface to label those searches as cut off, so that nobody reads them as finished.

In the Claude Agent SDK for Python, two search tools report this. `Glob` matches file paths against a pattern, and `Grep` searches files with a regular expression. The output of each includes an optional `stoppedByMessage` key, which is True when a message sent to Claude stopped the search. The key requires Claude Code v2.1.354 or later, so on an older version its absence says nothing about whether a message stopped the search.

```python
def search_label(output: dict) -> str:
    if output.get("stoppedByMessage"):
        return "Search stopped by a new message"
    return ""
```

One function covers both tools, because the key has the same name in each.